# Decision Guide: Analytics or the Admin API for Claude Science Usage

An organization can track Claude Science adoption and usage in Analytics or through the Claude Enterprise Admin API. The plan and the question being asked decide which one fits.

**Start with the plan.** The Claude Enterprise Admin API is available on Enterprise plans only. An organization on any other plan doesn't have the API route, which leaves Analytics as the place to look.

**Choose Analytics to view adoption and sessions.** Open it from the user menu and select the Claude Science tab. An administrator already in Organization settings > Claude Science can get there through the Monitor usage link.

**Choose the Admin API for per-member data in code.** It returns Claude Science usage next to the organization's other products. Per-member figures come from this endpoint, inside the `science_metrics` object:

```
GET /v1/organizations/analytics/users
```

| Question about a member | Field in `science_metrics` |
| - | - |
| How many distinct sessions? | `distinct_session_count` (null on aggregated rows where a distinct count can't be computed) |
| How many messages? | `message_count` |
| How many skill invocations? | `skills_used_count` |
| How many delegations? | `delegation_count` |
| How many remote compute jobs launched? | `remote_compute_job_count` |

A delegation is a handoff to a specialized agent within a Claude Science session, and the remote compute field counts jobs launched from Claude Science sessions.

**Mind the scope on either route.** Use of the Claude Science plugin in Claude adds to counts of active members, sessions and skills, whereas other counts, such as messages, cover only the standalone Claude Science app.